**Making Claude discard a cached access token**

An API can prompt Claude to throw away its cached access token and fetch another from your authorization server on the following request. The exception is a token that was only just issued, which Claude keeps. Returning an ordinary `403` won't cause the refresh. For APIs called through a Claude Tag authorization server connection, the two responses that do are `401`, and `403` accompanied by a `WWW-Authenticate: Bearer` challenge whose error is `invalid_token`.